Rogo was extending Felix, its agent orchestrator, and its broader finance AI platform beyond material creation to the full arc of a deal process, from origination through execution, according to Head of Product Strib Walker. He said Claude's strengths in long-context reasoning and artifact generation were part of what makes that possible; the platform had Claude Opus 4.7 and Claude Sonnet 4.6 integrated. Walker also said Rogo expected the workflows it takes on to get longer and more complex.